**Q: Why bother logging message IDs ourselves? Surely the Safety Cases API shows us whatever gets flagged.**

It can't always return the text, so your own logs are the fallback in two situations. The first is a message read (a request to read a flagged message) that returns no content, with `details.content` set to `null` because no copy was stored or Anthropic can't return the stored copy. The second is a message that stays unreadable and has no Transcript, the record you would otherwise look for in the workspace's Case bucket, if it has one.

Logged message IDs support the investigation in both situations. The deadline applies regardless: respond to the Safety Case within its 7 days.